**I'm new to the Claude Compliance API and about to write a parser for the security posture call. What does the response look like at the top level?**

A call to `GET /v1/compliance/organizations/{organization_id}/security_posture` returns a `SecurityPostureRetrieveResponse` object, which describes an organization's security controls and their results at one moment. Your parser should expect five top-level fields:

- `type` is always `"security_posture"`.
- `comments_status` says whether attestation comments were read.
- `controls` is an array of objects holding the organization's controls.
- `evaluated_at` is the date-time at which every control was evaluated.
- `organization_id` is the organization's UUID.

Because `type` never varies, it takes the same value in every response from this endpoint.